**Why a Zoom webhook signature check fails**

Anthropic's knowledge-work-plugins repository on GitHub has a partner-built folder, and in it is the Zoom plugin, a Claude plugin for planning, building and debugging Zoom integrations. Its webhooks skill carries a short troubleshooting guide titled "Common Issues", which offers quick diagnostics for three Zoom Webhooks problems: signature verification that fails, timeouts with retries and duplicate events, and URL validation that fails.

The first of these shows up as a 401 response or an "Invalid signature" error. A webhook signature is checked by computing an HMAC, a hash keyed with a secret, over a message and comparing the result with the signature that arrived on the request. The guide names three common causes of a mismatch, and each concerns one input to that calculation.

The body can be wrong. A handler that parses the JSON and then serializes it again may produce text with different whitespace or a different key order, and an HMAC computed over that re-serialized body no longer matches. The remedy is to capture the raw body before JSON parsing and to verify against those exact request bytes.

The secret can be wrong. The guide names the specific confusion: the webhook secret versus the OAuth secret.

The message format can be wrong. The guide calls it a prefix, and it has to be included exactly:

```text
v0:{timestamp}:{body}
```

For more on signature checking, the guide refers readers to `verification.md`.